**Q: I added our telemetry variables to server-managed settings, figuring that covers the whole org. Regular Claude Code cloud sessions report fine, but Claude Tag is silent. Why?**

Server-managed settings don't configure Claude Tag sessions, so the gap is expected. When you put `CLAUDE_CODE_ENABLE_TELEMETRY` and the `OTEL_*` variables in the server-managed `env` block, Claude Code fetches them at startup on the surfaces where those settings apply, and Claude Tag isn't reached by that route. To get OpenTelemetry data from Claude Tag channel sessions in Anthropic-hosted environments, add the variables to the cloud environment's own environment variables instead, on the shared environment that is your organization's default or is pinned to the channel. Leave collector tokens out of those variables, since everyone using the environment can read them.